**The server log in self-hosted Claude Managed Agents**

The server log is written to standard error. A self-hosted Claude Managed Agents server creates no log files to go with it. When the server runs under Docker, Kubernetes, or a service manager, that system picks the log up from standard error. How long the log lasts from then on is determined by your log pipeline, not by the server.